**A 400 caused by the date in a Claude fallback beta header**

Mistyping or guessing the date in the refusal-fallback beta header produces a 400 from the Claude API, because only two dates are recognized. Which one to send follows from how `fallbacks` is written in the request body. The scalar `fallbacks: "default"` needs the July value, while an array of model objects works under either June or July. The exact strings for `anthropic-beta` are `server-side-fallback-2026-06-01` (array only) and `server-side-fallback-2026-07-01` (array and scalar).